**Q: Timestamps started showing on my Claude Code messages in VS Code and I never enabled them. Can I hide them? And can I update a plugin marketplace from inside the editor?**

Both trace back to Claude Code 2.1.290 (October 5, 2026). That release changed message timestamps in VS Code to show by default. To hide them, turn off the setting named Claude Code: Show Message Timestamps.

For marketplaces, the release added a way to review and run a plugin marketplace's install or update command from the Manage plugins dialog in VS Code. Open that dialog, review the command, and run it from there.